**Should user profile permissions get their own statement?**

*I like tight policies, so on Claude Platform on AWS my one `Allow` statement uses our workspace ARN. Now the app needs to manage user profiles and list workspaces. Can I append those actions there?*

Put them in a second statement with `Resource: "*"`. An IAM statement whose `Resource` is a workspace ARN does not grant them, because they are account-scoped. That covers `ListWorkspaces` and all six user profile actions:

- `CreateUserProfile`
- `GetUserProfile`
- `ListUserProfiles`
- `UpdateUserProfile`
- `DeleteUserProfile`
- `CreateUserProfileEnrollmentUrl`

Appending them to the workspace-scoped statement would leave the app without those permissions.